**Trade-off analysis: keep or clear old thinking in a long game-master session**

A role-playing game uses Claude Sonnet 5.6 through the Claude API as its narrator, with sessions that run for hours. Thinking is on, so responses include thinking blocks that hold Claude's reasoning. Claude models either keep thinking from all earlier turns or keep only the turn in progress, and they apply that default on their own. Claude Sonnet 5.6 is in the first group. Thinking block clearing can shift the default either way, and it covers progress updates too.

**Option 1: keep the blocks.**
- Prompt cache hits remain possible across the session.
- Model performance is not harmed.
- The blocks are billed as input and use the context window, but they don't draw on `max_tokens`.
- The window fills sooner. The API accepts a request even when input plus `max_tokens` exceeds the window, and generation that hits the limit ends with the `stop_reason` `model_context_window_exceeded`.

**Option 2: clear older blocks.**
- Less thinking remains in the window.
- Cached messages miss from the cleared block onward, while the cached tools and system prompt are untouched.
- With interleaved thinking, which places blocks between tool calls such as dice rolls, a strip or a drop can invalidate more of the cache.

**Recommendation.** Keep the default while sessions fit, and use token counting before sending to see how large the conversation is. Accept the message cache miss from clearing when window space becomes the tighter constraint.

**A related choice.** For a complicated battle scene that needs more careful reasoning, append per-message effort or put guidance in the newest user message. Both leave tools, system prompt and messages cached. Changing `thinking.type` or `budget_tokens` would cause a miss on messages.